Listing, searching, creating and updating are the four actions on approval templates named in the tools of the Adobe Workfront plugin for Claude. Listing corresponds to `approvals_list_templates`, and a search by template name corresponds to `approvals_search_template_by_name`. For a new template the tool is `approvals_create_template`, and for changing an existing one it is `approvals_update_template`.